**Q: I found plugins/example-plugin/commands/example-command.md in anthropics/claude-plugins-official. What is it for?**

It is a reference example. The file defines a slash command for a Claude Code plugin, meaning a command the user runs by typing `/` and its name. It exists to show how such a command is structured and which options go in the frontmatter, the YAML block at the top of the Markdown file. It follows the legacy `commands/*.md` layout, and the plugin's README says the file is kept as a reference for that layout. Its frontmatter description states the purpose:

```yaml
description: An example slash command that demonstrates command frontmatter options (legacy format)
```